**Q: First Claude project here. In what order do the pieces go: writing the prompt, improving it, testing it, deciding what "good" looks like?**

Improving the prompt comes last. Anthropic's prompt engineering guide assumes these three things already exist before you begin:

1. A clear definition of the success criteria for your use case
2. Some ways to test empirically against those criteria
3. A first draft prompt that you want to improve

If any of them is missing, spend time establishing it first. Prompt engineering then means working on that draft with the criteria and tests already in hand. For tips on the groundwork, read Anthropic's page "Define success criteria and build evaluations." If the draft is what you lack, the metaprompt recipe in the Claude Cookbook, a prompt generator notebook, can produce one.